A job-application helper browses career sites and drafts cover letters through a `draft_letter` tool that its developer wrote. After moving from Claude Haiku 4.5 to Claude Sonnet 5.6, requests that include the browser use toolset fail with a 400 error.

The culprit is a leftover beta header, `fine-grained-tool-streaming-2025-05-14`. On Claude Sonnet 5.6, sending it with a computer use or browser use toolset returns a 400 error. Code from Claude Haiku 4.5, Claude Sonnet 4.5, or Claude Sonnet 4 might still send it.

Remove the header and use the per-tool setting that replaces it. Add this field to the definition of each user-defined tool that needs it, here `draft_letter`:

```json
{"eager_input_streaming": true}
```

User-defined tools that don't need it can be left as they are.